# Group settings and user settings in Zoom's granular scopes, compared

Zoom's API treats a group's settings and a user's settings as different endpoints, and the granular OAuth scopes reference in the partner-built Zoom plugin (anthropics/knowledge-work-plugins repository) lists different scope strings for each. The table gives the base scope and the suffix variants listed for it, where "none" means the scope also appears without a suffix.

| Target | Read scope | Update scope | Suffixes listed |
|---|---|---|---|
| Group settings | `group:read:settings` | `group:update:settings` | `:admin`, `:master` |
| Group locked settings | `group:read:lock_settings` | `group:update:lock_settings` | `:admin`, `:master` |
| Group webinar registration settings | `group:read:registration_settings` | `group:update:registration_settings` | `:admin`, `:master` |
| User settings | `user:read:settings` | `user:update:settings` | none, `:admin`, `:master` |

On the group side, three read and update pairs divide the settings by kind, and each carries a suffix. On the user side, the settings pair also comes in an unsuffixed form, and its read scope serves a second endpoint: "Get meeting summary templates" has no scope of its own and lists `user:read:settings` and `user:read:settings:admin`, without `:master`.

Several attributes of a user have dedicated scopes apart from the settings pair. A password update uses `user:update:password`, an email update uses `user:update:email`, and a status update uses `user:update:status`. Reading a user's permissions uses `user:read:list_permissions`, and uploading a profile picture uses `user:write:profile_picture`. The reference lists each of these five in unsuffixed, `:admin` and `:master` variants, the same three variants that it gives for user settings.